A growth story in investment banking materials can draw on three preferred templates. One addresses organic growth ("Proven ability to generate organic growth"), one addresses margins ("Consistent margin expansion over [period]"), and one addresses revenue ("Demonstrated track record of X% revenue CAGR", where CAGR is compound annual growth rate). They are the growth-narrative patterns in the IB Terminology Reference of the ib-check-deck skill, pitch-agent plugin, in Anthropic's anthropics/financial-services repository.